A marketing agency's operations manager hears from staff who ask whether the Claude app tracks which buttons they click. He wants an accurate answer and a way to switch it off.

In Claude Desktop on third-party (3P), this is non-essential telemetry: product-usage analytics covering feature adoption, session counts, and UI interactions. It serves to understand how the app is used in aggregate, and it carries no prompt or response content. From Claude Desktop 20.3155.0, it can include a new user's answer to the question about what kind of work they do. On Claude Platform on AWS and Claude Models on Google Cloud (Anthropic managed), Anthropic can link usage metrics to the organization's workspace.

Setting `disableNonessentialTelemetry` to `true` means no product analytics leave the device. The key defaults to `false`, or to `true` with a bootstrap server.